# Decision guide: is this plugin's `allowed-tools` field exempt in Claude Code?

Plugin skills and commands pre-approve tools in their `allowed-tools` frontmatter. In Claude Code v2.1.284 or later, the `allowManagedPermissionRulesOnly` setting applies to that field unless the plugin comes from one of four places: a marketplace in your managed settings, one of your organization's claude.ai marketplaces, Anthropic, or a session-only load. The cases below assume that version and that the setting is on.

| Where the plugin comes from | Exempt? |
|---|---|
| A claude.ai marketplace that your organization added | Yes, while the developer is signed in to that organization, whether or not `extraKnownMarketplaces` lists it |
| A default marketplace that claude.ai hosts itself | Yes, on the same sign-in condition |
| A claude.ai marketplace of one member's uploads | Not under the claude.ai category |
| A built-in plugin | Yes |
| An official marketplace registered from Anthropic's GitHub organization | Yes, when it has no `ref` or `path` field |
| A synced plugin that claude.ai marks as official | Yes, in cloud sessions |
| A session-only plugin, such as one loaded with `--plugin-dir` | Yes, apart from the Claude Desktop and `anthropic-skills` cases |

The last row may surprise administrators. To stop developers from loading plugins with `--plugin-dir`, turn on `disableSideloadFlags`, which blocks the flag.

A marketplace that you define inline with the `settings` source has conditions of its own, worth checking when `/status` lists one of its skills as ignored. It should contain no `command` plugin entries. Each `npm` plugin entry should have a `registry` field, and its `package` should be a bare name like `@example/formatter`, free of any version, URL, or `npm:` alias.